**Where to go in Entra for Claude provisioning versus login settings**

Admins chasing a Claude email mismatch often end up in the wrong part of Microsoft Entra ID, because provisioning and login are split across two admin areas. To reach the SSO/OIDC app, open App registrations. To reach the app that handles SCIM provisioning, which Claude Enterprise plans and Console organizations can use, open Enterprise applications. Despite the shared word, that label is simply what Microsoft calls integrated apps and says nothing about which Claude plan the organization has.